The Vanta plugin is an entry in the Claude plugin marketplace on claude.com. It connects Claude to Vanta's security and compliance platform, and it makes that connection through the Vanta MCP server (MCP stands for Model Context Protocol). Once the plugin is installed, a user can work with their Vanta compliance tests from inside a Claude session.